New analysts at a subscription company keep asking a data engineer the same things about one table: what each row stands for, how often it refreshes and who looks after it. She wants a standard write-up. The `/explore-data` skill in Anthropic's knowledge-work-plugins data analyst plugin includes a Markdown schema documentation template for documenting a dataset for team use. It opens with six header fields:

```markdown
## Table: [schema.table_name]

**Description**: [What this table represents]
**Grain**: [One row per...]
**Primary Key**: [column(s)]
**Row Count**: [approximate, with date]
**Update Frequency**: [real-time / hourly / daily / weekly]
**Owner**: [team or person responsible]
```

Grain states what a single row represents. Row Count is approximate and carries a date. Update Frequency is real-time, hourly, daily or weekly, and Owner names the responsible team or person, which answers her colleagues' recurring questions.